The starter project for the MCP (Model Context Protocol) chatbot in Claude Academy's course "Building with the Claude API" has no document tools yet, since the learner builds them later. Typing a question like "what do the documents say?" at its chat prompt shows the consequence. Whatever comes back cannot have passed through the document tools, so the reply is the model answering on its own. Once that functionality exists, the MCP server will own it, because the server manages document operations.